Judgment was the deciding quality for Miro's Kate Hostetler after she personally cross-tested every frontier model, as she reported to Anthropic in a customer Q&A. She valued a model that holds the full picture through long-running, multi-step work where, she said, other models lose the thread. She also wanted pushback on loose logic, a warning when strategy is off, and to be told "what I need to hear, not just what I want to hear." Hostetler credited these traits to Claude, and specifically to Claude Opus 5.